"Learn to work agentically" is a part of AI Fluency for Scientists (beta) on Claude Academy. It explains that in a chat the user directs every step, so the AI saves time only while the user is there. It then shows how to hand over a whole workflow and how to know whether the result can be trusted. Learners finish with a tested skill that does part of their work the way they would, and an agent that reports on their field every week.